Nine skills in the Claude for Manufacturing plugin depend on the output of one other skill. The plugin is designed so that none of its skills hard-codes a configurable value, which means settings specific to a plant have to live in one place that the rest consult. That place is the `onboarding` skill, which gathers the values and produces what those nine skills read.